**When Claude sums tool results in its own reply**

Selecting approved travel items, totaling them and checking each sum against a budget all happened in the model's written answer when `claude-sonnet-4-6` handled a mock team expense API through regular tool calling. David Kim's entry, for instance, read $21.68 + $46.12 + $1,008.68 + $46.43 = $1,122.91, marked under budget. This run appeared in a Python example in the Claude Cookbook dated November 24, 2025. For large tool results like these, the Claude API offers a way to shift the processing into Claude-written code that runs in the Code Execution environment, called Programmatic Tool Calling.